`/v1/files` and `/v1/skills` are the request paths for Anthropic's Files API and Skills API:

```
/v1/files
/v1/skills
```

Now that both APIs are out of beta, requests to these paths no longer need beta headers. Anthropic's changelog adds that requests which still send the beta headers keep working, so sending them is optional and does not break a request to either path.